# Design note: a consistent first-pass contract review for a legal team using Claude Cowork

**Goal.** Every incoming contract gets a first-pass review scored the same way, whichever reviewer picks it up, and that review is waiting when the paper reaches the queue.

**Base.** We start from the Commercial Legal plugin, one of the twelve practice-area plugins for legal teams. It checks vendor agreements, NDAs and SaaS subscriptions against a purchasing-side or sales-side playbook, watches renewals and cancel-by deadlines, routes escalations to the proper approver, and produces summaries for business stakeholders.

**Capturing our practice.** We run the plugin's /cold-start-interview skill. It learns how the team handles commercial contracts through an interview and writes our team practice profile.

**Customizing the skill.** The plugin's /review skill is only a starting point. After a real review, we either adjust it with our own practices or save the work as a new skill:

```
Make what we've done in this task so far into a skill, or edit the /review skill with my feedback.
```

The customized /review carries our playbook, red-flag list and fallback positions. Sharing it with teammates is what makes the scoring uniform.

**Automation.** A scheduled task runs the customized skill each weekday morning. We create it by asking Claude or by opening **Scheduled** in the sidebar:

```
Set up a scheduled task for weekdays at 9am: check Contracts/Intake for new files and run /review on each one, writing the clause table and redlined draft to a subfolder named for the counterparty.
```